A backend developer at a sales-training startup has a Linux bot that enters Zoom calls, and he is unsure at what moment to begin capturing media and what to check beforehand.

In the raw-recording flow of the Zoom plugin's `meeting-sdk/linux` skill, recording begins inside the `MEETING_STATUS_INMEETING` callback. Three checks run in order: the recording controller must not be null, `CanStartRawRecording()` must return `SDKERR_SUCCESS`, and so must `StartRawRecording()`.

```cpp
// In MEETING_STATUS_INMEETING callback:
auto* record_ctrl = meeting_service->GetMeetingRecordingController();
if (!record_ctrl) {
    throw std::runtime_error("recording_controller_unavailable");
}

if (record_ctrl->CanStartRawRecording() != SDKERR_SUCCESS) {
    throw std::runtime_error("raw_recording_not_permitted");
}

SDKError record_err = record_ctrl->StartRawRecording();
if (record_err != SDKERR_SUCCESS) {
    throw std::runtime_error("start_raw_recording_failed");
}
```

Each failure has its own message, so he can tell a missing controller from a lack of permission or a failed start. For denied raw recording permission, the skill points to `meeting-sdk-bot.md`.